**Comparison: Claude Platform on AWS and Claude on Amazon Bedrock**

AWS customers have two ways to use Claude through AWS. When Anthropic announced in its changelog that Claude Platform on AWS had become generally available, it also said that Claude on Amazon Bedrock remains available. The newer offering did not replace the Bedrock route; both exist side by side.

According to Anthropic, what separates the two is who runs the service. Claude Platform on AWS runs on infrastructure that Anthropic manages. On Amazon Bedrock, AWS is the data processor.

| | Claude Platform on AWS | Claude on Amazon Bedrock |
|---|---|---|
| Status | Generally available | Remains available |
| Who runs the service | Runs on infrastructure Anthropic manages | AWS is the data processor |

For the first of these, Anthropic spells out what is included: the Messages, Files, and Message Batches APIs, Claude Managed Agents, Agent Skills, tool use, and code execution. It adds that new features and betas reach Claude Platform on AWS on the same day they ship on the Claude API. The service is run on Anthropic's infrastructure even though the customer reaches it through AWS.